When a working tree is owned by another user, git running inside Anthropic Sandbox Runtime (srt) can be told to regard chosen directories as `safe.directory`. A command started from a subdirectory, for instance, may need the top level of the repository marked this way. The setting reaches git by way of `GIT_CONFIG_*` environment variables, and marking a directory does not by itself make it writable. The option that holds these directories is `git.safeDirectories`.